Whether a streaming Claude request in Go uses beta types depends on whether the tool runner is involved. A request that only streams a reply stays with the non-beta side of the Claude API Go SDK: the parameters are `anthropic.MessageNewParams` and the call is `client.Messages.NewStreaming`. Once the runner is wanted to build messages and run tool calls, both the type and the namespace switch to beta. The request becomes a `BetaMessageNewParams`, wrapped in `anthropic.BetaToolRunnerParams` and passed to `client.Beta.Messages.NewToolRunnerStreaming`.